**Signing in to Claude from a phone's browser when mobile apps are blocked**

Members of a Team or Enterprise organization can still sign in to Claude from a phone's browser even after an owner blocks the Claude Mobile apps for work accounts. Claude on the web and Claude Desktop both keep working as before. The reason is that the Mobile app restriction setting applies only to Claude Mobile apps.